Before sitting down with a target's leadership team, Marcus, an operating partner, worries about asking generic questions and missing the weak spots. He needs pointed things to ask, figures to compare the answers against, and warning signs worth pressing on.

Those three needs match what `/dd-prep` asks for. It is a slash command in the private-equity plugin of Anthropic's anthropics/financial-services repository on GitHub, meant for preparing a diligence meeting or expert call. Its instruction to Claude reads:

```
Load the `dd-meeting-prep` skill and generate targeted questions, benchmarks, and red flags to probe.
```

Running the command therefore points Claude first to a skill named `dd-meeting-prep`, and then to three outputs: targeted questions, benchmarks, and red flags to probe. Marcus remains responsible for verifying them, since the repository says that nothing in it constitutes investment, legal, tax, or accounting advice.